A product designer asks Kenji, an Android engineer at a meal-kit company, for a badge showing unread support messages and a banner when something goes wrong. Kenji needs to know which events the support conversation reports to his code.

The chat pattern in the partner-built Zoom plugin's Android Contact Center examples (GitHub repository anthropics/knowledge-work-plugins) registers a `ZoomCCChatListener` that overrides six callbacks:

```kotlin
service.addListener(object : ZoomCCChatListener {
    override fun unreadMsgCountChanged(count: Int) {}
    override fun onClientEvent(event: ClientEvent) {}
    override fun onEngagementEnd(engagementId: String) {}
    override fun onEngagementStart(engagementId: String) {}
    override fun onLoginStatus(status: IMStatus?) {}
    override fun onError(error: Int, detail: Long, description: String) {}
})
```

The example leaves every body empty. Kenji can put his badge update in `unreadMsgCountChanged`, which receives an `Int` count, and his banner in `onError`, which receives an `Int`, a `Long` and a `String` description. Both engagement callbacks pass an `engagementId`, and the `IMStatus?` given to `onLoginStatus` is nullable.